Adding "answer directly and do not think" to a prompt seems a natural reaction to leaked `<thinking>` tags, yet it makes the leak more likely when thinking is off. An application that has to run with thinking off on the Claude API should search its prompts for wording like that and delete it. The advice covers two setups: Claude Sonnet 5.5 using the `"between_tools"` thinking type, and Claude Opus 5 using `"disabled"`. In both, what needs removing is the instruction not to think.